**A colleague mentioned the Mary plugin for Claude, and I got the impression that it shows where each answer came from and even tells you what it skipped. Have I understood that correctly?**

Yes, that matches how Mary's listing in the Claude Marketplace describes the plugin. The listing states: "Every answer comes from your documents with the source cited, including what was left out, and why." That claim has three parts. Answers are drawn from the user's own documents, each answer cites its source, and the answer also covers the material that was omitted along with the reason for omitting it. This is the listing's own description of Mary, a plugin for extracting, interrogating and verifying the complete fact record of a matter directly from Claude.